**Q: Our gateway started warning about `chatTabEnabled` at startup after a Claude Code update. Is that setting going away?**

Yes. `chatTabEnabled` is one of four settings that Claude Desktop stops accepting on December 17, 2026. Claude Code 2.1.340 added startup warnings to the gateway for those four settings, so the message you see when the gateway starts is advance notice of that date. The 2.1.340 changelog entry gives `chatTabEnabled` as its example and does not name the other three. The cutoff belongs to Claude Desktop, while the warning itself comes from the gateway.